Asking an agent where an infographic might help deliver a point, then reviewing its suggestions and pushing back on some, is the kind of back-and-forth that Descript's Head of AI Product, Aleks Mistratov, called impossible with one-shotting (producing a final result in a single pass) and workflows. He said the agent makes it far more possible. The design goal is to leave the creator in charge and hand off the drudgery, which is why Descript frames Underlord as a "co-editor to assist in creation" and not a one-shot tool.